An editor at a trade magazine, Devon, stores article pitches in Teable. One column fills in a short summary automatically, and an automation includes an AI step that drafts a reply. After connecting Teable to Claude through the Teable plugin, he assumed Claude now wrote those summaries, and he wanted to know for certain before adjusting his instructions.

Claude does not write them. According to the Teable plugin's listing in the Claude marketplace, AI fields, routines, App Builder and the AI steps inside apps and automations run on AI models that Teable operates. In the listing's words, "Teable's models, not Claude, write those results." So Devon's summary column and the drafted replies come from Teable's models. The plugin gives him, from Claude, ways to browse tables, query and edit records and run read-only SQL, but the AI features built into Teable stay on Teable's side.